The `/explore-data` skill of Anthropic's Data Analyst plugin tells Claude where to begin when working out lineage, meaning which tables feed which, in an unfamiliar data environment. The starting point is the "output" tables, defined as what reports or dashboards consume. From there Claude is instructed to trace upstream by asking what tables feed into them. These are the first two steps of the skill's procedure for lineage and dependencies.